Hana, a UI designer, drops screenshots into Claude Code and wants a reminder about her design-review checklist added whenever a message carries an image. Until now she has typed the reminder by hand.

A `UserPromptSubmit` hook, which runs before Claude processes a prompt, can detect this. On Claude Code v2.1.348 or later, its input includes an `attachments` array covering images and documents sent with the prompt. Every entry has a `type` of `image` or `document`, and an entry can also carry a `media_type` and, for a saved image, a `file_path`. Hana's hook looks for an entry whose `type` is `image` and adds her checklist as context.

A file she references by path, such as with `@`, does not appear in the array, so those messages won't trigger the reminder. The hook also receives `session_title` when the session has a custom title.